**I need to cut off one person's Claude Code access under Console billing. Would archiving the Claude Code workspace do it?**

It would cut off far more than one person. Archiving the Claude Code workspace disables Claude Code sign-in through Console billing for your whole organization.

Remove the individual instead. Each member who signs in to Claude Code with a Claude Console account gets a per-user API key in the Claude Code workspace, and that key depends on its owner's membership. It stops working once the owner is removed from either the Claude Code workspace or the organization. Workspace keys don't share this behavior, so removing the person won't disable one of those in the same way.